On her second day at a logistics company, Nadia needs to learn where shipping rates are calculated in a large repository she has never seen. She wants an answer, not edits, and she doesn't want forty files dumped into her Claude Code conversation.

Claude Code's built-in Explore subagent covers this case. A subagent works in its own context window and returns a summary, and Explore is a fast one meant for file discovery, code search, and codebase exploration. Claude delegates to it when it needs to search or understand a codebase without making changes, which keeps the exploration results out of the main conversation context.

Explore's tool set excludes Edit, Write, and NotebookEdit. It does include Bash and MCP tools, and like every built-in subagent it inherits the parent conversation's permission rules.